Ninety days is all that a Claude Enterprise MCP tunnel's proxy identity lasts when the tunnel stack's setup component created the certificates, and requests fail once it expires. Someone or something therefore has to arrange renewal. An operator on Docker Compose must set up that schedule personally, while an operator on Helm gets the schedule from the chart. The credential being renewed, which identifies your proxy to Anthropic, is the server certificate.